Teaching a group live through a Flutter app built on the Zoom Video SDK calls for an instructor who hosts the session, along with a way to manage the participants. Transcription and control of cloud recording are optional extras. The Zoom plugin for Claude, a partner-built plugin in `anthropics/knowledge-work-plugins`, presents this arrangement in its Video SDK Flutter guide as the live class or cohort experience.